A firm with its own vocabulary, formatting standards, data providers, and way of doing analysis can make Claude's finance tooling match. Terminology, processes, and formatting rules go into skill files. MCP connectors can be replaced or added for the firm's providers, and workflow instructions can be adjusted. The changes are made either by editing files in the firm's copy of the repository or by asking Claude to do the customizing. Anthropic's financial services plugins are meant to be adapted this way.